# Questions operators ask about changing releases when grants are on

Workload authorization grants (WAG) are a beta feature of self-hosted Claude Managed Agents. The server signs a short-lived JWT that identifies an agent and trades it at an authorization server for an OAuth access token, which the agent uses to call a protected MCP server. A vault credential of type `wag` ties the grant to that MCP server.

**Does anyone outside my team need to hear about an upgrade?**
Yes. Read the incoming release's `CHANGELOG.md` before upgrading and look for changes to grants. Pass what you find to the administrator of every authorization server.

**If the upgrade has to be undone, which release's instructions apply?**
The complete rollback procedure is in the documentation packed in the archive of the release you're leaving. The archive of the older release you're returning to isn't the place to look.

**What should I capture first?**
Save what the API reports for every active `wag` credential before the rollback begins. The caller has to be able to read all vaults, and an `admin` is one such caller.

**Can I return to 0.17 and keep my grant settings?**
No. Releases 0.17 and earlier have no grants, and they can't start while `agent_identity.wag` is set.

**Do API clients change for a 0.17 or earlier target?**
They must stop sending the `self-hosted-2026-12-01` beta. Those releases refuse it on environment and skill requests.